**Q: I recall that double-pressing ESC was how you killed background agents in Claude Code, and that version 2.1.47 left that alone. Is that right?**

No, 2.1.47 is the release that changed it. In Claude Code 2.1.47 the shortcut for killing all background agents became `ctrl+f`, replacing the double press of ESC. From that release, pressing ESC cancels the main thread while background agents continue running, which the changelog describes as giving you more control over agent lifecycle. The same release also simplified teammate navigation: rather than using both Shift+Up and Shift+Down, it uses only Shift+Down, and the selection wraps around.